**My `claude -p` script gets its tool calls denied even though interactive Claude Code runs them fine. What's different?**

The starting permission mode differs. In Claude Code v2.1.302 or later, a `claude -p` run or an Agent SDK run with no permission mode set begins in Manual mode, which SDK options and settings files spell `default`. In that mode, a call that needs approval is denied unless one of four things approves it:

* an allow rule, meaning a permission rule that pre-approves the call
* a hook
* a `canUseTool` callback
* `--permission-prompt-tool`

Supply one of those approvers, or start the run in auto mode with `--permission-mode auto`, where a classifier model reviews the calls. If auto mode isn't available to the session, Claude Code falls back to Manual.